In a home-renovation planner, one Claude agent estimates costs, another lists materials and a third drafts a timeline. The developer's backend reads each homeowner request and uses keyword rules to pick the agent, and the rules keep misfiring.

Claude Managed Agents lets one agent delegate to others through the optional `multiagent` field of `agents.create()`. The object's type is `multiagent_20261001`. Its `subagents` part holds `predefined_agents`, the roster of agents that this agent may hand work to. In TypeScript, with `roster` standing for that list:

```ts
const lead = await client.beta.agents.create({
  name: "Renovation Lead",
  model: "claude-opus-5-6",
  multiagent: {
    type: "multiagent_20261001",
    subagents: { type: "enabled", predefined_agents: roster },
    workflows: { type: "enabled" },
  },
});
```

The `workflows` part controls dynamic workflows. They are on unless disabled, and workflow runs call for an added line in the agent's system prompt, which this minimal example does not yet include.